**Planning for the two-to-three-business-day allowlisting step**

An administrator connecting Claude Desktop on third-party inference to Microsoft 365 may need to wait two to three business days for allowlisting with Anthropic. That wait, along with granting tenant consent to Anthropic's connector app and registering one desktop client app, applies to the Anthropic-hosted remote connector. An organization can skip the allowlisting step by registering a single dedicated public client app and using the local Microsoft 365 connector, which is built into Claude Desktop.